**Three IDs in the Inference hooks prompt payload. Scope of each? Nullable?**

All three are opaque, and they cover different scopes in the prompt frame, the JSON body Anthropic sends your AI security server before inference (Claude Enterprise organizations only).

- `request_id` is a string that identifies the frame, for correlation. It equals the `webhook-id` header.
- `session_id` is a string or null and identifies the conversation, when one exists.
- `tenant_id` is a string or null and identifies the organization the request belongs to.

Two cautions apply to `session_id`. Don't parse it. For Claude Code, it's also a best-effort value asserted by the client, so treat it with that level of confidence.